A contractor debugging a Go admin tool notices that looking up one particular release of an add-on never brings back what he expects. The code compiles. He passed the add-on's ID as the second argument, as he had done when listing releases.

The method involved is `client.Organization.Plugins.Versions.Get` in the Anthropic Go SDK, which reads one version of an organization's plugin. Its positional string argument is the version, not the plugin ID. Both values are strings, so the compiler doesn't catch the swap. The sibling methods `New` and `List` do take `pluginID` in that position.

```go
// params is an anthropic.OrganizationPluginVersionGetParams
v, err := client.Organization.Plugins.Versions.Get(ctx, version, params)
```

The call maps to GET /v1/organizations/plugins/{plugin_id}/versions/{version} and returns `*anthropic.PluginVersion`.